No tokens to expire, no rate limits and no API changes: these advantages mean that, for data needed once a day, a file sent on a timer often beats a live integration outright. Claude has the tool send its file daily to a chosen address, watches that inbox, and parses what arrives. Anthropic's Small Business plugin describes this as the scheduled export path in its build-connector skill, for systems missing from both the Claude connector directory and Zapier that can still email or drop a file.